Adobe for Claude, Adobe's plugin in the Claude marketplace, lists a group of tools whose names begin with `asset_`. They are `asset_add_file`, `asset_add_file_check_status`, `asset_copy_assets`, `asset_create_folders`, `asset_initialize_file_upload`, `asset_finalize_file_upload`, `asset_get_presigned_urls`, `asset_inline_preview`, `asset_preview_file`, `asset_search`, `asset_share_link`, `asset_invite_collaborators`, `asset_list_collaborators`, `asset_license_and_download_stock`, and `asset_migrate_guest_storage`. Other tools, such as `acrobat_proxy` and `animate_design`, are listed alongside this group.